Two similarly named entries confuse a developer at a podcast network. The company works on Google Cloud and needs episode descriptions in Korean and German now, with a research agent on Managed Agents planned for the same languages later.

The entries are Claude Models on Google Cloud (Google managed) and Claude Models on Google Cloud (Anthropic managed). For multilingual support, the Google managed offering lists the Messages API alone, as Available for all models. The Anthropic managed offering lists the Messages API and also Managed Agents, both Available for all models.

Episode descriptions written through the Messages API fit either offering, and the language support is always on. The research agent is what separates the two: only the Anthropic managed offering lists Managed Agents. If the network wants both projects on one Google Cloud offering, the Anthropic managed one covers them.